# Worked example: reading status, timing and usage from a Bedrock thread response

Archive Session Thread, a beta Managed Agents endpoint of the Claude API on Amazon Bedrock, answers with a `BetaManagedAgentsBedrockSessionThread` object describing one execution thread of a session. Here is part of a sample 200 response:

```json
{
  "type": "session_thread",
  "status": "idle",
  "stats": {
    "active_seconds": 0,
    "duration_seconds": 0,
    "startup_seconds": 0
  },
  "usage": {
    "active_seconds": 0,
    "cache_creation": {
      "ephemeral_1h_input_tokens": 0,
      "ephemeral_5m_input_tokens": 0
    },
    "cache_read_input_tokens": 0,
    "input_tokens": 0,
    "list_cost": { "amount": "2500", "currency": "USD" },
    "output_tokens": 0,
    "server_tool_use": {
      "web_fetch_requests": 0,
      "web_search_requests": 3
    }
  }
}
```

The excerpt omits the remaining top-level fields: `id`, `agent`, `archived_at`, `created_at`, `parent_thread_id`, `session_id` and `updated_at`.

Start with `status`, the current execution status. It reads `"idle"` here, and the other possible values are `"running"`, `"rescheduling"` and `"terminated"`.

Next comes `stats`, which carries timing statistics. In this sample all three of its counters are 0.

The `usage` object is cumulative for the thread. Token counts appear in `input_tokens`, `output_tokens` and `cache_read_input_tokens`, while `cache_creation` splits into `ephemeral_5m_input_tokens` and `ephemeral_1h_input_tokens`. Under `server_tool_use`, this thread shows three web search requests and no web fetch requests. Note that `list_cost.amount` is a string, `"2500"`, paired with a `currency`. The name `active_seconds` occurs in both `stats` and `usage`.

Both objects are populated in this sample. For a thread that has never run, `stats` and `usage` are each null rather than objects.